Neon's connector for Claude, listed in the Claude marketplace, works with data held in Lakebase Postgres. Its listing states that it can run SQL there, including transactions. It can also inspect a table's schema and diff table schemas to show how they differ. Users request these operations through natural language commands in Claude, and the listing advises reviewing and authorizing actions before they execute.